**Where Escape takes you from the text in Claude Docs**

Leaving the text with Escape typically puts focus on the first control in the row of buttons above the doc. Pressing Return there (Enter on a Windows keyboard) activates whichever button has focus, the Left and Right arrows travel along the row, and Home or End jumps to one end of it. That row is the doc's toolbar in Claude Docs, and the control at its start is the doc tabs button. The landing spot is usual but not guaranteed.